A `turn.step` stub, which answers a model request in Claude Code's place during a mod test run with `claude plugin test`, is written as an async generator rather than a plain function. Every `yield` emits one piece of the model's streamed reply, and the `return` value becomes the result of the entire request.

```typescript
on('turn.step', async function* ($, e) {
  yield { kind: 'text', index: 0, text: 'ok' }
  return { turnId: e.turnId, index: e.index, answer: 'ok', toolUses: [], stopReason: 'end_turn', usage: null }
})
```